**Q: I teach science, and someone told me that Anthropic's bio-research plugin holds up the Foldscope as a big deal mostly because of how many people it reaches, not because of what the microscope itself can do. Did I hear that right?**

You heard correctly. The plugin's Optimization Function Selection skill, which helps scientists choose the metrics for judging a project's impact, sums up the Foldscope as "Massive reach × modest utility = transformative for education." The utility is modest, rated MEDIUM for functional microscopy, while the reach is rated VERY HIGH at millions of students globally. Multiplying the two produces the verdict of transformative for education. For communicating the invention, the skill suggests the line "Democratizes microscopy for global education."